**Limit resets and a cancelled Claude plan**

Limit resets that remain unused on a Claude account should be used before a cancelled paid plan ends. Anthropic can't guarantee that they'll be available if the person resubscribes later. A cancelled Pro, Max, or Ultra subscription stays active until the end of the current billing period, so that remaining time is when to use any limit resets left over.